To let a Model Context Protocol server run a long job as an MCP task when the Claude Code session isn't interactive, and isn't in the cloud, use either the Agent SDK or `claude -p` with `--input-format stream-json`. Receiving the result depends on leaving the input open until the task has ended. Three environment variables also need the right values:

- `CLAUDE_CODE_MCP_AUTO_BACKGROUND_MS`: not `0`
- `CLAUDE_CODE_DISABLE_MCP_TASK_BACKGROUND`: not `1`
- `CLAUDE_AUTO_BACKGROUND_TASKS`: set to `1`